**Pressure, promise and obstacles in retail AI**

Anthropic's "The enterprise AI transformation guide for retail" begins with a foreword headed "The AI imperative for retail: what separates leaders from laggards." The foreword describes retail leaders as facing intense pressure from three directions. Margins are razor-thin. Amazon and digital-native brands are raising what customers expect from the shopping experience. Customers themselves demand instant gratification together with personalized service.

Against that background, the foreword argues that AI is already transforming retail operations, and it gives two examples. Better demand forecasting reduces inventory carrying costs, meaning the expense of holding unsold stock. Personalized experiences increase on-site conversion rates, meaning the share of visitors who go on to buy. The guide also cites PwC, which reported that 88% of executives planned to increase AI investment in their teams in the year the guide was written, with 53% of industries increasing AI usage year-over-year.

Investment plans do not settle how to proceed, however. According to the guide, the path to AI transformation remains unclear for many retail leaders, and it names four obstacles. The first is technical: technology stacks are fragmented across e-commerce platforms, point-of-sale systems, inventory management, customer relationship management (CRM) and marketing automation. The second is financial, since seasonal demand volatility makes return on investment (ROI) difficult to predict. The third concerns customer service, where automation and the "human touch" sit in tension. The fourth is about people: finding talent that understands both retail operations and AI capabilities remains challenging.